Kling 3 Pro in QuickDesign has no reference grammar, the tag syntax such as `@Image1` that Seedance R2V (reference-to-video) prompts use, and it accepts only a single `--image` input. Audio is supported through `generate_audio`. The QuickDesign skill for the @quickdesign/cli tool adds that the voice character Kling 3 Pro produces is generally weaker than Seedance's when the audio is speech.